A build engineer has been asked to get an automated safety review running whenever someone proposes a change to his team's plugin catalog, and he wants a starting file that works.

The `scan-plugins` action in anthropics/claude-plugins-community comes with an example workflow, `.github/workflows/scan-plugins.yml`:

```yaml
name: Scan Plugins
on:
  pull_request:
    paths:
      - '.claude-plugin/**'

jobs:
  scan:
    runs-on: ubuntu-latest
    permissions:
      contents: read
      id-token: write   # only needed for the WIF auth path
    steps:
      - uses: actions/checkout@v4
        with:
          fetch-depth: 0
      - uses: anthropics/claude-plugins-community/.github/actions/scan-plugins@<PINNED-SHA>
        with:
          anthropic-api-key: ${{ secrets.ANTHROPIC_API_KEY }}
```

It triggers on pull requests that touch `.claude-plugin/**`, runs on `ubuntu-latest`, and checks out with `actions/checkout@v4` and `fetch-depth: 0`. The job gets `contents: read`. The second permission, `id-token: write`, is needed only for Workload Identity Federation (WIF), the keyless way to authenticate to Anthropic. With a static API key, as shown here, he can drop that line.